Instructors at a community college report that opening Claude from the college's connected platform sometimes seems to go nowhere. Mei, the systems administrator, wants to compare how many attempts started with how many finished, instead of relying on anecdotes.

If the college's connection is an LTI platform integration, Anthropic's Compliance API logs its launches in two activity types. `lti_launch_initiated` records that an LTI launch was initiated, and `lti_launch_success` records that an LTI launch completed successfully. One request retrieves both:

```
GET /v1/compliance/activities?activity_types[]=lti_launch_initiated&activity_types[]=lti_launch_success
```

Mei can count each `type` per day, using `created_at` where it is present. A page may hold fewer than `limit` activities while `has_more` is still `true`, so her totals are complete only after she pages until `has_more` is `false`.